**Q: Tried my Agent Skill once on one model and it worked. Ready to share?**

Not yet. One run on one model falls short of the testing to complete before sharing a Skill:

1. **Create at least three evaluations.** Three is the minimum number.
2. **Test with Haiku, Sonnet and Opus.** Cover all three Claude model families, not only the one you used first.
3. **Test with real usage scenarios.** Real requests also let you verify that Claude can navigate the Skill's directory structure.
4. **Incorporate team feedback,** if that applies to your situation.

Only the last item is conditional. An author working alone still needs the evaluations, the three-model testing and the real scenarios.